**When a session started, what opened it, and how large it is**

A detail panel for a saved agent conversation might show its opening prompt, its creation time and its size on disk. Python apps using the Claude Agent SDK v0.1.51 or newer read these as `first_prompt`, `created_at` and `file_size` on the result of `get_session_info()`, which also carries `session_id` and `summary`. The size is a byte count. Creation time arrives as milliseconds, so it has to be divided by 1000 before `datetime.fromtimestamp` receives it.

```python
from datetime import datetime
from claude_agent_sdk import get_session_info

info = get_session_info(session_id, directory="/path/to/project")
created = datetime.fromtimestamp(info.created_at / 1000)
print(info.first_prompt, created, info.file_size)
```